**One buffer map keyed by `index` for the whole turn: safe?**

*To save code, I keep a single dictionary from block index to text across all the streamed responses in a Resumable Messages turn on the Claude API. A reviewer flagged it without saying why.*

The reviewer is right. Numbering restarts at `index` 0 with each response, so a block that paused at `index` 1 can return at `index` 0 and collide with a different block in your shared map.

Give each response its own set of blocks, and build them from every delta, including those marked `"replayed": true`, which repeat output the paused response already returned. The screen follows a separate rule in this beta: skip a replayed delta there if you already showed that output.